Transcripts and Safety Cases, along with storage and keys, are parts of Enterprise Frontier Safeguards (EFS) that a customer on Google Cloud's Agent Platform should raise with its Anthropic account team. The reason is that the other EFS documentation pages describe the Claude Console and not Agent Platform. EFS is in beta, and the same account team supplies access and the setup guide for this platform.